AI Fluency for Scientists (beta), a Claude Academy course, lists three abilities that learners have by the end. First, they can get help analyzing sensitive data without sharing the data. Second, they can ask for answers they can check, with the code, assumptions and sources shown. Third, they can hand off a whole workflow and test whether the result can be trusted.